In Anthropic's product-management plugin, `~~chat` is the placeholder for whatever chat tool the user connects. Slack is the MCP server included for this category, and Microsoft Teams is listed as another option. The plugin lives in the anthropics/knowledge-work-plugins repository, where its CONNECTORS.md notes that any MCP server in a category works.